**`patched (no change)`**

`patched (no change)` is the line ending that marks step 4 complete in the self-hosted Claude Managed Agents move to Agent Sandbox `v1beta1` on GKE. Step 4 loops over all sandboxes, claims, templates and warm pools in the cluster and runs this on each:

```bash
kubectl -n "$namespace" patch "$type" "$name" --type=merge -p '{}'
```

Every line of output must end that way. If a patch is refused, fix the cause, and keep repeating the loop until they all do.